**Tool result tokens in `browser_toolset_20260801`**

`browser_toolset_20260801` costs more than its definition overhead of about 6,600 input tokens, because what your application returns to Claude also consumes tokens. Image results, meaning screenshots and `zoom` images, are billed as image input. Text results count too: accessibility trees, page text, and console or network entries. These charges for the browser use tool come in addition to the tokens for member definitions and the tool use system prompt.